The Claude Admin API includes endpoints for Workload Identity Federation (WIF), and they create and manage three kinds of resource: service accounts, federation issuers and federation rules. These endpoints use the same `/v1/organizations` path prefix as the rest of the Admin API. They are the programmatic alternative to clicking through the Claude Console, suited to storing federation configuration as infrastructure as code, provisioning it from CI, and reproducing it in more than one organization.